**One S3 object, data of different ages: when does it get deleted?**

*Suppose part of what's in an object has expired and part hasn't. We're on Claude Platform with Amazon S3 for EFS. What happens, and is acting on it my job?*

The object waits for its newest contents. On Claude Platform with an Amazon S3 bucket as customer-owned storage for Enterprise Frontier Safeguards (EFS, in beta), Anthropic deletes a Sealed Safety Data object once everything in it is past the retention period, which is up to 28 days after you send the request. You don't set up any cleanup. There is an exception to plan for: old versions and some objects stay longer. Sealed Safety Data refers to your prompts, responses, and model reasoning, encrypted in Anthropic's format.